**Listed agents disappeared after an update**

If a lead agent had two subagents listed and has only one after an update, the update probably sent a list with a single entry. In the Claude Managed Agents beta, `predefined_agents` isn't merged: the list you send overwrites the stored one, so include every agent you want to keep. Leaving the list out preserves it, as it does any other omitted setting or field, and each object you do send must carry its `type`. These rules hold for updates that stay on the `multiagent_20261001` type, which Amazon Bedrock doesn't offer.